The **IP allowlist** toggle switches on IP allowlisting, a beta feature that lets covered requests reach an organization only from IP ranges that the organization lists. Its location depends on the kind of organization. For Claude Platform, it sits on the Security page of the Claude Console, at platform.claude.com/settings/security. For Claude Enterprise, it is in claude.ai, on the **Organization and access** page under **Organization settings**. Flipping the toggle has no effect of its own: the setting changes only once you save.